**Our group is moving from bench findings toward the clinic. Does Claude's Bio Research plugin offer anything for planning a study or deciding what to work on?**

It offers both, under what its marketplace listing calls translational work. According to that listing, the Bio Research plugin for Claude can generate "FDA/NIH-compliant clinical trial protocols", where FDA is the Food and Drug Administration and NIH is the National Institutes of Health. For deciding what to work on, the plugin can apply a systematic research problem selection framework. The listing puts a third capability in the same translational group: converting lab instrument output files to Allotrope Simple Model format. Clinical trial design is also named as one of the plugin's common workflows.